# Briefing: Access and Tools in the AppFolio Realm-X Connector

**What it is.** The Claude marketplace carries a listing for AppFolio Realm-X, a connector through which AppFolio users can operate their portfolio directly from Claude. The listing presents it as a way to extend the AppFolio experience to Claude and to get work done in AppFolio from there. It offers an "Add to Claude" link.

**What tools it lists.** Only one tool appears under the listing's Tools heading:

```
chat
```

**How Claude works with Realm-X.** According to the listing, the connector goes beyond API access. Claude is able to communicate with Realm-X agent-to-agent, that is, as one agent talking with another. The listing adds that Claude can take on processes that have multiple steps and handle them from the opening prompt through to completion.

**What controls access.** The listing addresses this in one sentence: "Your AppFolio user permissions securely govern all activity." The permissions in question are the ones the user holds in AppFolio, and the claim covers everything done through the connector. That scope takes in the multi-step processes that Claude handles with Realm-X as well as simpler requests.

**Whose claims these are.** The statements about agent-to-agent communication and about permissions come from the AppFolio Realm-X listing itself, which is published at claude.com/marketplace/plugins/appfolio-realm-x.